**Pruning expired `clear_at` messages from history**

*Once a `clear_at: "next_user_message"` message stops rendering, it's dead weight. My history compactor can strip it, right?*

Leave it in. A turn-scoped system message in the Claude Messages API stops rendering once a later user message arrives, but later requests must resend it in `messages` byte-for-byte. Once cleared, it adds no input tokens. On models with preserved thinking, dropping or rewriting it makes later thinking blocks fail the prefix check, and the request can get a 400 error.

```json
{"role": "system", "content": "Reply in one paragraph.", "clear_at": "next_user_message"}
```

The message is text-only: no `tool_addition`, `tool_removal`, `output_config`, or `cache_control`. Send the beta header value `mid-conversation-system-clear-at-2026-08-21` in `anthropic-beta`, or in the body's `anthropic_beta` array with InvokeModel on Amazon Bedrock (`bedrock-runtime`).